Diego writes computer-vision code for a fitness coaching startup. His Linux app is receiving frames from a Zoom class, and he must learn each frame's dimensions, its orientation and where the pixel bytes are.

In the Zoom Meeting SDK for Linux, the class `YUVRawDataI420` describes raw video in YUV420 (I420) format, with separate Y, U and V planes. The Linux reference in the partner-built Zoom plugin (anthropics/knowledge-work-plugins) lists its methods by return type:

- `uint32_t`: `GetStreamWidth()`, `GetStreamHeight()` and `GetBufferLen()`, the total buffer length.
- `char*`: `GetYBuffer()`, `GetUBuffer()` and `GetVBuffer()` for the three planes, and `GetAlphaBuffer()` for the alpha channel.
- `int`: `GetRotation()`, the rotation angle.

Diego reads the width and height from the first two methods, takes the plane pointers for pixel data, and checks `GetRotation()` for the angle. The reference notes that methods and types may vary by SDK version, so he confirms them in the headers.